A backend developer with ten years of experience is about to start working with an AI that edits code, and he wonders what his own job becomes when he no longer types most of the changes. Hércules Gimenes, Software Engineering Lead on Brex's Product AI team, answered that from his experience with Claude Code, Anthropic's agentic coding solution. "Claude Code offers a mindset shift," he said. "Instead of being in the driver's seat, you're the reviewer of the changes that Claude introduces. You're guiding the vision and direction." In this arrangement the engineer sets the direction and reviews what Claude changes. According to Anthropic's October 2025 article on Brex, engineers there came to focus on architecture and problem-solving rather than spending time on implementation details.